**MCP servers are required to repeat structured output as JSON in a text block, so my client can read only the text and be safe, correct?**

That isn't guaranteed. In the Model Context Protocol (MCP), a structured tool result SHOULD also carry its serialized JSON in a text block, but this is only a SHOULD, so the text copy may be absent. A client that forwards only text would then hand Claude an empty result. The Rust client in the "Build an MCP client" tutorial (docs version 2026-07-28) guards against this. `payload` holds the joined text blocks, and when it is empty the client serializes `structured_content`, the result's structured data, and sends that:

```rust
if payload.is_empty() {
    if let Some(structured) = &tool_result.structured_content {
        payload = structured.to_string();
    }
}
```